**Q: Can my orchestrator read its workers' instructions to work out what each one is good at?**

No. An orchestrator in Claude Managed Agents (beta `managed-agents-2026-04-01`) can't see the system prompts of the workers it delegates to. Its `create_agent` tool takes an agent name and a task string, and everything the orchestrator believes about how workers behave comes from its own system prompt. You therefore have to keep two texts in agreement: the description of the workers in the orchestrator's prompt, and the workers' actual prompts. Nothing on the server enforces that match, so a worker prompt can drift away from what the orchestrator was told. If your team has several worker types, name them explicitly in the orchestrator's prompt.